**If I tell the hillclimb to reduce latency, what happens to accuracy and the other metrics my eval records? Are they ignored?**

They become guardrails. In a hill-climb on a Claude-powered app's eval, every recorded metric other than the target turns into a constraint that must not regress outside noise. The loop doesn't try to improve accuracy in your case, but accuracy has to hold. Guardrails are one of three things your goal determines. It also sets the primary target that the analyzer, the step that reads transcripts and proposes changes, is pointed at each round, and it sets the metric that the stopping condition is phrased against. With your goal, both of those would be latency.